An IT administrator at a factory is hooking the maintenance software up to Claude and has to work out what access the connection needs. She wonders whether diagnosing breakdowns depends on permission to edit records.

It does not. The breakdown-diagnosis skill in Anthropic's Claude for Manufacturing plugin is designed for read-only access to the CMMS, the plant's maintenance management system. It treats write access "as an upgrade rather than an assumption."

The reason is that a CMMS connector's write scope, its permission to change records, is not assumed. The skill's worked example is Limble, which is added through `custom-connector`, and the skill notes that Limble's write scope is not confirmed in Limble's public setup guide. With a connector live, the skill reads assets, maintenance history and preventive maintenance plans from it, and its output remains a draft that the technician applies.